Checking a long list of test questions by hand is wearing out a quality assurance analyst, who wants each row of her spreadsheet to be checked automatically. The Retrieval Augmented Generation (RAG) cookbook in Anthropic's claude-cookbooks repository shows one way to arrange this with the Promptfoo evaluation tool.

The evaluation uses the same data as the cookbook's tutorial notebook, `guide.ipynb`. The authors split that data into two CSV files, `end_to_end_dataset.csv` and `retrieval_dataset.csv`, matching the cookbook's two evaluations of end-to-end performance and of the retrieval system.

They then added a column named `__expected` to each dataset. That column is what allows Promptfoo to run assertions, meaning checks on the output, automatically for each row. When an evaluation is complete, the terminal prints the results for every row in the dataset.